**Recipe: a throwaway agent, tried by hand and then by script**

Use this for a Claude Managed Agents idea that may not survive the week. All commands belong to the `ant` CLI, whose `beta:` prefix adds the `anthropic-beta` header.

**1. Provision without `ant apply`.** Feed the agent's definition to `ant beta:agents create <<'YAML'` and note the ID that comes back. Revisions go through `ant beta:agents update --agent-id ... --version N`. Keeping those IDs is up to you, since only `ant apply` records them in `claude-lock.json`.

**2. Explore by hand.** Once a session exists, `ant beta:sessions connect "$SID"` gives you a live transcript and an input line. Enter sends. For a prompt of several lines, break them with Ctrl+J or Alt+Enter.

**3. Repeat by script.** `connect` needs an interactive terminal unless it runs with `--web`, so it does not belong in a script. There, `ant beta:sessions:events send` delivers messages and `ant beta:sessions:events stream` follows the session:

```sh
ant beta:sessions:events send --session-id "$SID" \
  --event '{type: user.message, content: [{type: text, text: "Summarize X"}]}'
ant beta:sessions:events list --session-id "$SID" --transform 'content.0.text' -r --format json
```

The value of `--event` is the whole event, written inline. The `list` call extracts `content.0.text` from the events.

**Watch the order.** `stream` delivers only what is emitted after it opens. If you add it for live output, start it ahead of `send`.

**If the idea survives.** An agent made in step 1 cannot be adopted by `ant apply`. Writing a file for it creates another agent.